Build with WordPress is a Claude marketplace plugin for WordPress projects, and it includes skills for WooCommerce and Jetpack. The plugin's listing on claude.com says that these skills let users do three things: add commerce, preview and deploy. They sit alongside the plugin's guided site builder and its site auditor for accessibility, design and performance.